A hotel-booking company has an old finance script that pulls Claude usage and cost numbers with plain HTTP requests. A new hire, asked to move it to the TypeScript SDK, can't find a method for either call and suspects that the endpoints have been shut off.

They still work. The script uses the Admin API's older usage and cost reports:

```
GET https://api.anthropic.com/v1/organizations/usage_report/messages
GET https://api.anthropic.com/v1/organizations/cost_report
```

Both are legacy but still supported. They are not in the Anthropic SDKs, so raw HTTP is the correct way to call them, and the script can stay as it is.

If the team wants usage and cost data through an SDK, the Usage and Cost Analytics API is available under `client.beta.organization` as `.analytics.usage` and `.analytics.cost`. It serves both Console and Claude Enterprise organizations.